Only the hostname was wrong in a toy maker's product-catalog assistant on Kubernetes, so the engineer never asked for a new token. A colleague reviewing her fix still suggests deleting "the old token Secret" as a final tidy-up.

She should decline. For a Claude Enterprise MCP tunnel installed with Helm, the values setting `tunnel.connectTokenSecret` names the Secret that holds the connect token. After a tunnel domain or ID correction, the old Secret is deleted only if a new connect token was stored. She stored none, so there is no replaced Secret to remove.

Had the fix needed a new connect token, she would have recorded the old name from `tunnel.connectTokenSecret`, created a new Secret (named `tunnel-connect-` plus a timestamp), switched to it, and deleted the recorded old Secret during cleanup.

In both cases, the `mcp-tunnel` Secret is kept.